**Our team has to pick a new technology vendor soon, and I assumed the IDC Quanta plugin only answers research questions about markets. It won't help with the actual buying, will it?**

It will. Technology sourcing, meaning help with choosing a technology, is the second half of what IDC Quanta offers in Claude. Its marketplace listing names four things it helps with: requirements, a scored vendor shortlist, an RFP (request for proposal), and negotiation preparation. The listing describes this sourcing help, like the plugin's market intelligence, as grounded in live IDC data. An IDC subscription is required.